A virtual home staging site shows each room photo at many display sizes, so its developer prompts Claude for window positions on a scale of 0 to 1000. The virtual curtains keep landing beside the windows.

Claude does poorly with normalized coordinates like these. The prompt should request absolute pixel coordinates, for example: "Give each window's bounding box in absolute pixel coordinates." The site's own code then does the normalizing, as in this Python:

```python
x_norm = x / resized_width * 1000
y_norm = y / resized_height * 1000
```

Here `resized_width` and `resized_height` describe the image Claude processed, before padding. They equal the uploaded size when the photo is within the model's limits: 2576 px on the long edge and 4784 visual tokens for Claude 4.7 and later models, or 1568 px and 1568 visual tokens for all others.